Seven questions have to be answered before a third-party MCP server is trusted with a plant's production data. Who publishes and maintains it, and when did it last change? What are its licence and dependencies? Which transport does it use? Where does it run, and who hosts it? Is read-only enforced? What scope does it request, and where does it send data? Who owns the security review? Any point on which the listing is silent is recorded as *not found*. This review is the obligation that comes with the quicker-than-building option at Tier 2 of the access ladder in the Claude for Manufacturing plugin's custom-connector skill.